During code review, a security engineer finds that the service supplying Claude Desktop settings decodes the incoming token, reads the user ID and trusts it, without checking who signed it.

A Claude Desktop bootstrap server must authenticate each caller. It verifies the bearer token's signature against the identity provider's JWKS (its published signing keys) and checks `iss` (issuer), `aud` (audience) and `exp` (expiry). Anything else is rejected with `401`. Inside a Node.js handler using `jose` with Microsoft Entra ID:

```js
import { createRemoteJWKSet, jwtVerify } from "jose";

const TENANT = process.env.ENTRA_TENANT;
const CLIENT_ID = process.env.CLIENT_ID;
const JWKS = createRemoteJWKSet(
  new URL(`https://login.microsoftonline.com/${TENANT}/discovery/v2.0/keys`),
);

export async function handleBootstrap(req, res) {
  const token = (req.headers.authorization ?? "").replace(/^Bearer /, "");
  let payload;
  try {
    ({ payload } = await jwtVerify(token, JWKS, {
      issuer: `https://login.microsoftonline.com/${TENANT}/v2.0`,
      audience: CLIENT_ID,
      algorithms: ["RS256"],
    }));
  } catch {
    return res.status(401).json({ error: "invalid_token" });
  }
  // authorize the caller next
}
```

Authorization against the directory is a separate, required check.